"Applied and measured", "proposed" and "needs an eval" are the status tags for changes in a preserved-thinking migration, the process of removing edits that invalidate `thinking` blocks on Claude API models such as Claude Haiku 5.5. Every change carries exactly one. The first comes with before-and-after measurements, the second with the expected effect, and the third marks behavior-affecting fixes that have no eval, safety fixes aside.